A federation issuer's `issuer_url`, registered with Anthropic for Workload Identity Federation, has to be the same value that the SPIFFE issuer writes into the `iss` claim of its JWT-SVIDs (the workloads' signed identity tokens). In `discovery` mode, where Anthropic reads an OIDC discovery document, that value is the public URL of the trust domain's discovery endpoint. For example, tokens whose `iss` is `https://oidc-discovery.prod.example.com` go with an `issuer_url` of `https://oidc-discovery.prod.example.com`.